**I lost the ID of a host rule that I added to a Claude Tag Bundle last week. How do I find it, and do I need to handle paging myself?**

List the Bundle's domain entries. In the Python SDK, looping over the result fetches more pages automatically:

```python
client = anthropic.Anthropic()

domains = client.beta.organization.claude_tag.bundles.domains.list(
    "capp_011CZkZjLP1cWxj5EtMmdgbq"
)

for domain in domains:
    print(domain.id, domain.match.hosts)
```

The response is a paginated list ordered newest first, and each entry's ID starts with `apr_`. The same call serves for audits, with one gap: it leaves out hosts that credentials allow, so read the Bundle's credentials as well. Listing is part of the Claude Tag API, which is in beta for Claude Enterprise organizations only.